**Why engineers may still have an old skill**

If a revised policy skill has not shown up in engineers' Claude Code sessions, check the distribution route. With a plugin served from a marketplace that your organization hosts, releasing the new version is only half of the job, since an admin must also enable auto-update, a setting that starts out off. With a skill committed to the repository, pulling the repo is what brings in the latest text.